T. Rowe Price's AI leadership model is the structure under which all of the firm's use of Claude runs. The firm announced it in August, ahead of the Claude expansion that it announced with Anthropic on September 10, 2026. The model places AI leaders inside two parts of the business, Investments and Global Distribution. It also charges T. Rowe Price Labs, the firm's enterprise AI and data innovation hub, with evaluating and scaling AI across the firm.